**Linked accounts** in Anthropic's Verification Portal is where a move between organizations begins. A Claude Platform user profile links to one Anthropic organization, so an admin or owner of the organization currently linked has to unlink it there. After that, your platform creates a new enrollment link and sends it to the end customer. Before the unlinking, the portal declines with **This partner profile is already linked to a different organization**.